**"Couldn't save it as your default" in Claude Code**

The notice "couldn't save it as your default" appears when Claude Code can't write your model pick to the user settings file, `~/.claude/settings.json`. Picking a model with `/model <name>` or `Enter` in the `/model` picker normally saves it there as your default. After a failed write you see something like:

```text
Set model to Fable 5.1 for this session only · couldn't save it as your default: ~/.claude/settings.json can't be written (EROFS)
```

The switch itself applied, so the current session runs on the picked model. Your default is unchanged, and the next session starts on the old value.